Overflowing text on an investment banking company profile slide is handled by dropping the font size 1pt and rendering again. The starting sizes, from smallest to largest, are 8pt for footer or source lines, 9pt for chart labels and dense tables, 10pt for ordinary table text, 11pt for body and bullets, 14pt bold for quadrant headers, and 24pt bold in the brand color for the slide title. These values are listed in the font table of fsi-strip-profile, a skill in the investment-banking plugin of Anthropic's anthropics/financial-services GitHub repository.